The Docker Compose form of the `doctor` command shows how a Claude Enterprise MCP tunnel client connects to Anthropic, including whether it goes through the network's HTTP forward proxy. It executes inside the `tunnel-client` service and points at the config file `/etc/tunnel-client/config.yaml`. Change to the deployment directory before you run it.

```bash
docker compose exec tunnel-client /tunnel-client doctor --config /etc/tunnel-client/config.yaml
```